**Q: Hi! I look after our internal admin tooling, which is all .NET, and someone asked whether we can sign a member of our organization out everywhere from code. Does the Anthropic C# SDK do that?**

It does. Version 13.6.0 of the Anthropic C# SDK, released on 2026-11-05, added support for signing organization members out everywhere. If your tooling references 13.5.0 or anything older, update the `Anthropic` package first.

The rest of 13.6.0 concerned error handling. It added an error code for ramp limit errors and error codes for External Key validation failures, which is relevant if your tooling also works with External Keys.